A veterinary nurse, Sam, has a wagging-tail animation meant as a custom Slack emoji and asks for it to be shrunk as much as possible. Anthropic's slack-gif-creator skill, which Claude can load to make Slack GIFs, shows one call as maximum optimization for an emoji:

```python
builder.save(
    'emoji.gif',
    num_colors=48,
    optimize_for_emoji=True,
    remove_duplicates=True
)
```

In this code `builder` is a `GIFBuilder`, the skill's utility that assembles frames and optimizes them for Slack. The call stacks three of the skill's size-reduction methods. Setting `num_colors=48` uses the low end of the 48-128 color range, where fewer colors mean a smaller file. Emoji mode, `optimize_for_emoji=True`, auto-optimizes, and `remove_duplicates=True` removes duplicates.

The skill reserves its optimization methods for cases where a smaller file has been requested, as Sam has done.